For its greenhouse-sensor analysis service, a farm-tech company installed a telemetry collector on a server, left the default settings alone, and confirmed that its own services report to it. Now the developer wants Claude's request traces to land there too and is about to paste in an address ending in `:4318`.

That address does not meet the requirements of an OpenTelemetry destination on the Claude API. The endpoint must speak OTLP/HTTP, accept protobuf encoding, and be reachable at an HTTPS URL on port 443. An OpenTelemetry Collector's OTLP/HTTP receiver listens on port 4318 by default.

There are two fixes. The developer can reconfigure the receiver to accept HTTPS on port 443, or place a load balancer or reverse proxy in front of the Collector. The destination's URL must then use a hostname, not an IP address.